**`model` and `environment_id` are returned as stored**

`model` gives Claude Tag sessions their default model, and `environment_id` says where they run. The Claude Tag API (beta, Claude Enterprise organizations only) checks each one at the moment it's written and not afterward. Should the model or the environment change later, responses go on showing the stored value, so seeing it in a response doesn't confirm that it would pass the check today.